**`CLAUDE_CODE_DISABLE_BACKGROUND_TASKS` and auto-backgrounding in Claude Code**

Setting `CLAUDE_CODE_DISABLE_BACKGROUND_TASKS=1` disables auto-backgrounding in Claude Code, as does running in bare mode. Auto-backgrounding is the step where Claude Code can move a foreground command to the background once it reaches its timeout. The result then reads, for example, `Command did not complete within its 120s timeout and was moved to the background`, followed by the task ID and the path of the output file; the seconds match whichever timeout applied. With the feature disabled, a timed-out command stops.

```bash
export CLAUDE_CODE_DISABLE_BACKGROUND_TASKS=1
```